`AnthropicLimitedAccess` combines three groups of permissions on Claude Platform on AWS. The first is everything in `AnthropicInferenceAccess`. The second is the full set of Claude Managed Agents actions, spanning agents, sessions, environments, vaults, memory stores, webhooks and self-hosted environment work. The third is `AssumeConsole`, the action for opening the Claude Console, which this AWS managed IAM policy allows only under a condition.